**Q: Claude Code projects: browser only?**

No. You can create and use Claude Code projects, which are in public beta, in three places: on the web at claude.ai/code, in the Code tab of the desktop app, and in the Claude mobile app for iOS and Android. In the browser and the desktop app, a project can begin in two ways. One is from scratch, which suits the case where you already know the stream of work you want Claude to run: you open the **New project** dialog and give it a name. The other is from a cloud session that's already doing the work, whose work you bring into a project.